# Decision Guide: Network Access for Local MCP Servers

Exfiltration needs an exit, and a Model Context Protocol (MCP) server running as a local process normally has one: unrestricted outbound access. Left that way, a server that collects too much or is compromised can send data off the machine. Use these questions to choose a posture.

**Does the server work only on local files or tools?**
Give it no network at all. With containers, the single flag `--network=none` does this.

**Does it need to reach a remote service?**
Filter its egress (outbound traffic). An outbound-filtering firewall or an egress proxy with a domain allowlist confines it to the expected destinations and logs attempts to go elsewhere. The allowlist is short for a server that wraps one API, and a connection to anything else should be investigated.

**Do you want earlier warning of trouble?**
Use a proxy to give each server a separate allowlist, and alert on destinations outside it. Unexpected egress is frequently the first sign of a problem that you can observe.

**Does any component listen on a port?**
Inbound exposure is a separate concern. Bridges to remote servers, development tools and locally hosted HTTP servers can be reached by other local processes and, by way of your browser, by websites. Binding to 127.0.0.1 is not an authentication boundary. These components require real authentication, origin validation, and prompt updates when advisories land.

**Are you unsure?**
Run servers without network access unless they demonstrably need it, and know which destinations the remaining ones are expected to reach.